A vice president at a mid-sized buyout fund has a meeting with her firm's investment committee next week and needs a first written case for the deal. She uses Anthropic's GitHub repository anthropics/financial-services, where the private-equity vertical plugin includes a slash command called `ic-memo`. Its file is `plugins/vertical-plugins/private-equity/commands/ic-memo.md`, and its stated purpose is "Draft an investment committee memo".

Her managing partner asks whether the output can go straight to the committee. The repository's README answers that: what these tools draft, memos included, is analyst work product meant for review by a qualified professional, and nothing in the repository is investment, legal, tax, or accounting advice. Every output is staged for human sign-off, and the firm remains responsible for verifying it. She plans to run the command for a draft and then review and revise it herself.